Before adding AI-written appointment reminders to a pet-grooming salon's booking software, Nadia wants a throwaway .NET program to see whether the idea works. Her team writes everything in C#.

The Anthropic C# SDK lets her call the Claude API from a console app. The package she adds is named `Anthropic`. She creates the project, moves into its directory, and installs the SDK there:

```bash
dotnet new console -n ClaudeQuickstart
cd ClaudeQuickstart
dotnet add package Anthropic
```

Her code replaces the contents of `Program.cs`. That is where she creates `new AnthropicClient()` and sends a request to Claude with `Model.ClaudeOpus5_6`. When the file is ready, one command runs the experiment from the project directory:

```bash
dotnet run
```

Credentials come from `ANTHROPIC_API_KEY`, or from an `ant auth login` sign-in if that variable is not set.